Ingrid's reporting job fails with a type error when it loads a record of a colleague's request for a higher Claude spending cap. She had declared the money fields as numbers in her data model, and the parser rejects the values it receives.

Her job calls the Claude API's Get Spend Limit Increase Request endpoint, `GET /v1/organizations/spend_limit_increase_requests/{spend_limit_increase_request_id}`. In its example response, the monetary values inside the `spend_summary` object are strings, not JSON numbers:

```json
{
  "amount": "50000",
  "currency": "USD",
  "period_to_date_spend": "12050.5"
}
```

In this excerpt, `amount` is `"50000"` and `period_to_date_spend` is `"12050.5"`, both in quotes, with `currency` set to `"USD"`. Ingrid changes both fields to strings in her model and converts them before doing arithmetic. Because `"12050.5"` has a fractional part, she parses to a decimal type instead of an integer.